"How did she see our totals?" asks the engineer who manages permissions at a karaoke-app company. A colleague working on the lyric-prompt feature has an AWS policy with no spending or consumption permissions at all, yet she read the company-wide numbers in the web interface for Claude Platform on AWS.

IAM policies do not fully limit what a Claude Console user can see. A Claude Console session covers the whole organization, and some Claude Console pages bypass IAM action checks. On those pages, a principal with either Claude Console role, Developer or Admin, can view usage, cost, and rate limits for the whole organization, whatever its IAM policies allow.

Moving her from Admin to Developer would not hide those figures. The control that matters is `aws-external-anthropic:AssumeConsole`, the action that authorizes opening the Claude Console. It should go only to principals who may see and act on the whole organization.